Sign-in to an MCP server keeps failing in the MCP Inspector's TUI client, and Rosa wants a written record stored next to her project to examine afterwards.

The TUI keeps a log file named `auth.log`, configured by two environment variables. `MCP_INSPECTOR_LOG_DIR` sets the directory that holds it and defaults to `~/.mcp-inspector`. `LOG_LEVEL` sets the level of that log as a pino level name and defaults to `info`.

```bash
MCP_INSPECTOR_LOG_DIR=./logs LOG_LEVEL=info mcp-inspector --tui
```

With this command, Rosa finds the file at `./logs/auth.log`. She can replace `info` with another pino level name to change the level. With neither variable set, the log is `~/.mcp-inspector/auth.log` at level `info`. Only the TUI reads these two variables, so they have no effect on the Inspector's web or CLI clients.